Two engineers at a freight-tracking company disagree about responsibilities. Their Ruby service both edits the shipment assistant's definition at boot and handles customer conversations, and they want a clear line between those jobs.

The recommended setup for Claude Managed Agents draws that line between two planes. The control plane is the creating and updating of agents and environments, and it is owned by the `ant` CLI, which syncs version-controlled definition files with `ant apply`. The data plane is the running of sessions, and it is owned by application code, which uses the stored agent ID.

Under this split, the boot-time editing leaves the service, and the code written with the Anthropic Ruby SDK starts sessions:

```ruby
session = client.beta.sessions.create(
  agent: stored_agent_id,
  environment_id: stored_environment_id
)
```

A change to the assistant's definition becomes a file edit followed by `ant apply`.